**I attached the wrong file to a Claude Managed Agents session. Must I delete the session and start over?**

No, you can remove just that resource. List what is attached, then delete the one you don't want:

```http
GET    /v1/sessions/{session_id}/resources
DELETE /v1/sessions/{session_id}/resources/{resource_id}
```

The first call is ListResources, and the second, DeleteResource, removes the resource from the session. The single-resource path supports two more verbs: `GET` retrieves that resource (GetResource) and `POST` updates it (UpdateResource). In Python and TypeScript these are `list`, `delete`, `retrieve` and `update` under `client.beta.sessions.resources`; Go uses `List`, `Delete`, `Get` and `Update` under `client.Beta.Sessions.Resources`. Claude Managed Agents is in beta, so raw HTTP requests carry `anthropic-beta: managed-agents-2026-04-01`.